**When Claude pauses for you, and when it only leaves a note**

A review comment with more than one plausible reading needs a human decision, and so does one that touches something significant in the architecture. In those cases Claude puts the question to you and holds off on acting. Repeated events, and events calling for no change, get lighter handling: a mention in the session, after which Claude continues. Both behaviors belong to auto-fix, the Claude Code feature that watches a pull request.